Tidying up before a handover, a developer at a library-catalog vendor plans to remove several old security sign-offs. He figures he can redo any he needs, and that the history will show whatever was lost.

On the Security posture page in claude.ai, both assumptions are unreliable. Clearing an attestation (the value a member saved on a control) deletes its comment, including a comment that he cannot see, and this cannot be undone. It also ends an attestation that is still in effect. Redoing it is not guaranteed, because the page does not always offer a way to attest on the control again afterward.

The history is only partial help. The Activity Feed records the clear, but the activity does not indicate that a comment was deleted. If a save was refused because his organization cannot see a comment, he contacts the Anthropic account team before clearing.